**Q: How do Stable MCP extensions get updated? And if two peers know different versions, which behavior wins?**

A Stable extension to the Model Context Protocol is published as revisions tied to core protocol revisions, in paths like this:

```
specification/stable/<name>/2026-07-28/
```

After publication, a revision is immutable, so nobody edits it in place. Pending changes collect in a `draft/` directory, and they take effect only when a new core protocol revision arrives.

Negotiation settles your second question. For any pair of peers, the extension behaves as defined for the protocol revision those two negotiate. If a client and server agree on `2026-07-28`, they follow the extension behavior defined for `2026-07-28`.